The `/matter-intake` skill in the litigation-legal plugin of Anthropic's claude-for-legal repository includes a confirmation step ahead of writing its files. It tells Claude to show the user two things first: the row destined for the `_log.yaml` matter log, and the content of `matter.md`, the narrative intake file. The prompt that accompanies them is: "Here's what I'll write. Flag anything wrong or thin before I commit."